A new hire on a video platform team has been handed a long list of tool names from an integration his colleagues use in Claude, and he wants a quick way to tell which tool belongs to which part of the product.

For the Bitmovin connector for Claude, the first part of each name answers that. The tools in its Claude marketplace listing fall into five groups by prefix:

- `encoding_`, as in `encoding_ask_bitmovin_encoding`
- `general_docs_`, as in `general_docs_fetch_docs_page`
- `observability_`, as in `observability_query`
- `player_`, as in `player_render_stream`
- `streamlab_`, as in `streamlab_createStream`

Reading the prefix first lets him sort any listed tool into encoding, documentation, Observability, Player or Stream Lab before he looks at the rest of its name.